**What an omitted field means in hillclimb `state.json`**

Hillclimb state schema v2 describes the JSON that an adapter hands to the renderer that builds `report.html`. Leaving a field out has different consequences depending on the field. Two types matter most here: an `Example` is one test case, and a `RepResult` is one repetition (rep) of one variant on that case.

| Field | If it is absent |
|---|---|
| `RepResult.rep` | The entry's array index is used, counting from 0. |
| `RepResult.status` | The rep finished `'ok'`. |
| `Attachment.kind` | It is inferred from `ref`. |
| `Example.id`, `Example.prompt`, `Example.results` | Not allowed; all three are required. |

**Absence as a signal.** `status` appears only on reps that did not end `'ok'`, so a healthy rep carries no such key. A cut-off rep is written with a string like `'truncated'`, and its `scores` object is present but empty:

```json
{ "status": "truncated", "scores": {} }
```

**Empty is different from missing.** `id` and `prompt` are strings, and `results` maps each variant id to a `RepResult[]`. The map itself has to exist on every `Example`, while the array under any one variant may have nothing in it:

```json
{ "id": "q12", "prompt": "Summarize the ticket.",
  "results": { "baseline": [{ "scores": { "pass": 1 } }], "v1": [] } }
```

**Inference for attachments.** An `Attachment` describes an artifact shown in the report, and `ref` says where it lives. An adapter that prefers to state the type explicitly picks `kind` from nine values: `image`, `svg`, `html`, `pdf`, `json`, `text`, `code`, `file` and `url`.